Handoffs, incident summaries and postmortem drafts come out of the Slack thread itself, by Anthropic's account of incident work with Claude. The webinar description lists the topic as "How handoffs, incident summaries and postmortem drafts come out of the thread." The thread in question is the one where Claude Tag, Claude acting as a teammate in Slack, is working, and the webinar is "Claude Tag on-call."